# Troubleshooting sessions after a self-hosted Claude Managed Agents restore

**A session that I deleted is back.** A database restore reverses deletes, archives, pauses, and forced stops newer than the backup. Once the agents are paused again, repeat each forced stop and redo other later changes, key revocations among them. Then archive the sessions that ended after the backup and delete the deleted ones a second time.

**The archive or delete is refused.** Check the session's state. While it is `running`, neither operation is accepted, and an `idle` session can turn down an archive when it has a queued message. Pause the agent that the session belongs to, wait for `paused`, and try again. Interrupting the session is a poor substitute, since the agent can then answer a queued message again. Unpause that agent after the final archive and delete, provided that you read the agent list before the restore and did not note the agent as paused or archive it.

**An agent made model and MCP calls although no sandbox had started.** Starting the servers is enough for unfinished turns to restart, along with those calls. To keep an agent from using a vault credential during those minutes, revoke the credential at its issuing service ahead of the restore.

**`/workspace` files are gone from some sessions.** Two groups of sessions lose those files after sandboxes start: the sessions that you just archived, and sessions newer than the backup. Copy their `/workspace` files after the archiving and before any sandbox starts.